**Two people in our Claude Enterprise org have different caps, and nobody remembers configuring either one individually. How does that happen?**

They are probably inheriting from different levels. In the Spend Limits API, the cap that applies to a member is called the effective spend limit, and it is resolved from a hierarchy of scope levels. A member with no per-user override inherits the limit configured for their group (if your organization uses group-based limits), their seat tier, or the organization-wide default. One colleague might be picking up a seat tier's limit while the other gets the organization default. To confirm, call `GET /v1/organizations/spend_limits/effective` and compare the `source` field on their two rows.